**`restartOnCrash`, `maxRestarts` and forced disconnects**

`restartOnCrash` and `maxRestarts` are fields that govern restarts of a Claude Code plugin's LSP (language) server, and they count a forced disconnect as a crash. Claude Code disconnects a server in three cases: its message headers exceed 64 KiB, a message body exceeds 32 MiB, or it writes non-protocol output to stdout. When Claude Code runs with `--debug`, it writes an error naming the cause to the debug log.